Tool calls that pass through a Claude Enterprise MCP tunnel start in a Claude product. For an organization working out whether its customer-managed key or Anthropic's key covers those MCP requests and their responses, the place to look is that product. The requests and responses inherit the key coverage of the Claude product that sends them through the tunnel.